**Which beta flag turns on skills in the Messages API?**

None is needed. A developer who has just used a beta feature such as the MCP connector, which requires a flag on `client.beta.messages.create(...)`, might expect the same for skills. Agent Skills (task-specific instructions and files that Claude loads when relevant) work on the Claude Messages API through the ordinary `client.messages.create(...)` method. Looking up which skills exist is equally free of beta headers: send `GET /v1/skills`.